**Q: I'd rather not repeat a workspace flag on every line of my `ant` script. Is there an environment setting, and what does it send?**

Set `ANTHROPIC_WORKSPACE_ID`. It's equivalent to the global `--workspace-id` flag of the Claude API's `ant` CLI. Either one takes a workspace ID of the form `wrkspc_...` and sends it as the `anthropic-workspace-id` header. This is for API keys scoped to the organization.

```bash
export ANTHROPIC_WORKSPACE_ID=wrkspc_...
ant models list
```

The single-command version is `ant models list --workspace-id wrkspc_...`.

Be careful if the script also runs Admin API commands. Those define their own `--workspace-id`, and there the value names the workspace that the command manages.